Anthropic's metrics-review skill, included in the product-management plugin, sets a limit on the number of OKRs (Objectives and Key Results) a team should carry. It advises against having too many and says that 2-3 objectives with 2-4 Key Results each is plenty. The skill also specifies what a Key Result should measure: outcomes, meaning user behavior and business results. Outputs, such as features shipped or tasks completed, are not what Key Results are for.